A nurse has accepted a job in another state and has two weeks to decide where to live. She already uses Claude to plan her move and would like to look at places to buy or rent, and at what different parts of town are like, inside the same conversation. The Claude marketplace on claude.com lists a plugin from Zillow that fits this need. A plugin is an add-on that gives Claude extra tools, and the Zillow listing sums up its purpose as "Search homes, rentals, neighborhoods, and affordability." To use it, she opens the Zillow page in the Claude marketplace, at claude.com/marketplace/plugins/zillow, and selects the "Add to Claude" button shown on the listing.